**Troubleshooting tests of `download_cli.py` in the Claude Agent SDK for Python repository**

These answers follow the verify skill in anthropics/claude-agent-sdk-python, which tests `scripts/download_cli.py` with stub executables standing in for `curl`, `bash` and `powershell`.

**The test set `CURL_BODY` to an empty string, yet the stub wrote its default script. Why?**
`CURL_BODY` is the variable that supplies the stub's fake download. The stub reads it with an expansion of the form `${CURL_BODY:-default}`, which handles an empty value as though the variable were unset. The empty-body branch needs its own `curl` stub that writes nothing to the output file, held in `$out`:

```bash
: > "$out"
```

**The run paused for several seconds. Has it hung?**
A pause is expected on the retry path, which performs actual sleeps. It waits for jitter of up to 5s, followed by 2s and 4s, so three full attempts need roughly 10 seconds.

**The PowerShell code never executes on Linux. How can it be tested?**
It lies behind `platform.system() == "Windows"`. A small runner applies `patch.object(m.platform, "system", return_value="Windows")`, paired with a stub `powershell` that reads the text passed to `-Command` and honours `$env:CLAUDE_CLI_INSTALL_SCRIPT`. According to the skill, no other test has a legitimate reason to force the platform.

**Would one run against the real network be simpler?**
The skill forbids it. The script shells out to `curl https://claude.ai/install.sh | bash`, or the PowerShell equivalent, and a live run overwrites the `claude` binary on the developer's machine. Running `bash install.sh` is prohibited, as is invoking `download_cli.py` on the real network with `latest`, `stable` or any case variant of them.